**Isn't Claude Code's /review only for pull requests? I want my local changes checked for bugs, and ideally fixed.**

`/review` is an alias of `/code-review`, and its default target is the current diff, which it checks for correctness bugs. Add `--fix` and Claude Code applies the findings. A pull request gets reviewed instead of the current diff when you pass a PR number. There is also `ultra`, which runs a multi-agent review in the cloud.

```
/code-review --fix
/code-review high 1234
/code-review ultra
```

The first line reviews your current diff and applies what it finds, the second reviews pull request 1234, and the third starts the cloud multi-agent review.